`web_search_20260209` is not eligible for Zero Data Retention (ZDR) in its default form, and neither are the other `_20260209` and later versions of the Claude API's web search and web fetch tools. Their dynamic filtering feature relies on code execution internally, which is the reason. Adding one field disables dynamic filtering and allows use with ZDR:

```json
{
  "type": "web_search_20260209",
  "name": "web_search",
  "allowed_callers": ["direct"]
}
```

With this setting the tool accepts direct calls only, and the internal code execution step is bypassed.